Kofi, a platform engineer, likes how Claude fixes bugs when teammates mention `@claude` in GitHub comments. Now he wants similar automation inside an internal tool that has nothing to do with GitHub workflows. His first idea is to have the tool open dummy issues just to set off the workflow.

That detour is unnecessary. The Claude Agent SDK is the choice for custom automation outside GitHub Actions. The Claude Code GitHub Action, `claude-code-action`, is itself built on the Claude Agent SDK, so Kofi would be working with the same foundation that the action uses. The dividing line is where the automation runs. Work that runs inside a repository's GitHub workflows, triggered by a mention or a GitHub event, belongs to the Claude Code GitHub Action. For his internal tool, Kofi should build on the Claude Agent SDK directly.